# Architecture decision record: certificate option for our Claude Enterprise MCP tunnel

**Status:** Accepted.

**Context.** The proxy in the tunnel stack, `mcp-proxy`, needs a server certificate from a certificate authority (CA) that the tunnel trusts. We deploy with Helm to two Kubernetes clusters, and both will share one CA. Nothing requires us to keep the CA key out of the deployment.

**Options.** There are three, and the rule is to go through them in order and stop at the first that fits.

1. *Your own server certificate.* The CA key stays outside the deployment, which no other option offers. We would create a dedicated CA and issue and renew the certificate ourselves. It is mandatory with `kubectl apply` and Kustomize, which we don't use.
2. *Your own CA.* We create the CA, and its key sits in the deployment. This option is meant for deployments that can't have a setup token or access to `api.anthropic.com`.
3. *Setup token.* An Owner's token lets the stack's setup component add the CA through the tunnel certificate API (beta). The CA key is in the deployment here too. It applies when neither of the others fits.

**Decision.** Clusters that share a CA must use option 1 or 2, which removes option 3. Option 1 is not forced on us, so we take option 2.

**Consequences.** Options 1 and 2 together are known as "your own certificates", and with them the Owner skips creating a setup token. The engineer will tell the Owner that none is needed. If we later move to `kubectl apply` or Kustomize, or the CA key has to leave the deployment, this record is superseded by option 1.